Marta administers internal apps for a sales organization. A colleague asks which permissions to request so that an app can list recorded videos and delete comments on them, and Marta hopes one broad permission will cover both.

The Clips reference in the partner-built Zoom plugin for Claude says that in the Zoom Clips API, scope names, the named permissions an app requests, are defined per operation and are frequently granular. Its endpoint tables give methods, paths, summaries and operation IDs, but not scopes.

The reference therefore says to check the Zoom API Hub operation page for the exact scopes before implementation. For Marta, that means looking up each operation separately: the page for `GET /clips` (`GetUserClips`) and the page for `DELETE /clips/{clipId}/comments/{commentId}` (`Deleteacomment`). She records the scopes each page shows before her colleague starts coding.